**How to work through the support-desk example without spoiling the answers**

`examples/support-desk` in Anthropic's `single-agent-loop-kit` repository is a small, runnable multi-agent support desk for Tamberwick Home, a fictional company. It exists for trying out the kit, which helps decide whether subagents should be folded into one main agent loop. Each subagent was built with a known right answer, so two parts of the example are meant to stay closed until the audit is finished.

1. **Open `RUNBOOK.md`.** It explains how to run the kit on this example.
2. **Look over the system to be audited.** That is `app/`, the starting design, in which a router sits in front of six subagents that each keep a separate prompt, tool set and context. Treat it as material to examine. Its gaps are deliberate, and the README warns against copying it as the base for another project.
3. **Check the eval runner.** Scoring is done by `evals/run_eval.py`. Run it with `--help` to see the options it accepts.
4. **Carry out the audit** and reach a verdict on each subagent.
5. **Read `ANSWER-KEY.md` afterward.** It lists the verdict each subagent was built to deserve, which gives something to compare your own conclusions against.
6. **Read `example-run/`, also after the audit.** It records two real runs of the runbook. One is a fold, where a subagent becomes a skill and tools in the main agent, and it includes the plan, results, traces and diff. The other, in `as-tool/`, covers a subagent that is called as a tool.